**The error suggests deleting, but check the history first**

A laundry pickup service adds a queue estimate tool midway through chats and names it `wait`. Pickup confirmations come back late through async tools on the Claude Messages API. A 400 arrives, `must leave the wait tool available after its last message`, and its text proposes removing a block.

The `tool_addition` block that defined the custom `wait` replaced the real wait tool. Removing that block is the fix that the error message names, and it is an option only if Claude never called the custom tool. If Claude did call it, the developer gives it another name, such as `queue_estimate`, in every block that defines it and in its earlier calls in `messages`.

Until one of those edits is made, a later reference to `wait` won't bring the wait tool back. Editing an already sent `system` message invalidates the prompt cache from that point on.